A slide in Claude Desktop on 3P (third-party mode) links to its video, with no embedded player, when embedded videos are off. Players for YouTube, Vimeo, Loom, and Google Drive load directly from those sites under the boolean `artifactsEmbeddedVideosEnabled` ("Allow embedded videos in artifacts", version 20.3155.0 onward). Setting it to `false` turns videos off, and Claude for Government keeps them off until it is `true`. Where Claude runs on people's computers, two more cases apply: `disableNonessentialServices` disables videos as well, and organizations under HIPAA receive none.